A checklist for a board-game rulebook editor has one line for "server authentication," and the developer ticked it after picking an identity provider and a subject pattern. He now expects the server to be able to call Claude on behalf of publishers.

That line should be two. In Linked billing (beta on Claude Platform), client authentication has a narrow job: it proves to `auth.claude.com`, Anthropic's authorization server, that a request comes from his app. It grants no access to the Claude API.

Claude API calls are made as the operator service account, the non-human account that bills linked customers, and that account authenticates with a federation rule of its own. He creates the service account together with its rule, then selects the account under **Operator service account** on the app's **Client authentication** tab and clicks **Save**.